**Gitignore patterns in Claude Code `Read` and `Edit` rules**

`Read(path)` and `Edit(path)` are the Claude Code permission rules that govern file access, and Claude Code reads the path inside them as a gitignore pattern. Parentheses within that path are matched as spelled, so a folder name that contains them can be written directly:

```text
Edit(./Finance (2024)/**)
```

This rule matches the folder called `Finance (2024)`. The path does have to work as a pattern. When an allow rule, which pre-approves an action, holds a path that isn't usable as a gitignore pattern, the rule approves nothing.